**Field lists for base64 and URL image sources**

A base64 source and a URL source are the two ways to fill the `source` of an image block in the Claude API, and their fields differ. The base64 form has three: `type` set to `"base64"`, `media_type` giving the format (for example `"image/png"`), and `data`. The URL form has two: `type` set to `"url"`, and `url`. In Python, with `image_data` holding a base64 string:

```python
base64_source = {"type": "base64", "media_type": "image/png", "data": image_data}
url_source = {"type": "url", "url": "https://example.com/image.png"}
```